**The idle event after a stop in Managed Agents async tools**

The idle event after a stop comes, if no message arrives, once each script has ended or needs an answer. This holds in Claude Managed Agents sessions (beta) with async tools, except for an error that comes as a thread starts to run again. Its reason depends on the scripts. With no script open, the event has the stop's own reason, such as `budget_reached` or `retries_exhausted`. If a call waits on you, it has `requires_action` instead.